The restore window for a customer-owned bucket in Enterprise Frontier Safeguards (EFS, in beta) lasts about 46 hours, measured from the request whose write failed. EFS customer-owned storage keeps a workspace's Sealed Safety Data in a bucket in your own cloud account. When a write to that bucket fails, Anthropic retries it. The request's data can be lost unless two conditions hold: the bucket works again inside the window, and each workspace stays on that bucket. Begin the repair as soon as you can.